**`claude mcp list` and `claude mcp get` with disabled servers**

`claude mcp list` and `claude mcp get` are Claude Code commands that report on MCP servers.

```
claude mcp list
claude mcp get
```

Version 2.1.238 of Claude Code, released August 20, 2026, changed how both commands treat a disabled server. Each now labels it `⊘ Disabled`, whereas earlier versions connected to the disabled server to run a health check.